A prefill, meaning an `assistant` message placed last in `messages`, isn't repeated in the Claude Messages API response. On Claude 4.5 and earlier models that aren't retired, Claude continues the prefilled text, and the response's `text` holds only the continuation. With Claude Opus 4.5, a prefill of `The answer is (` and a returned `text` of `C` give the full string `The answer is (C` once the application joins them in code.